The Claude Code extension for VS Code has a chat panel that works with a screen reader on its own, provided Claude Code is v2.1.236 or later. It doesn't depend on screen reader mode, the opt-in Claude Code mode that replaces the visual terminal interface with plain, linear, labeled text. A screen reader user on a qualifying version can use the chat panel without enabling that mode.